# Access and attribution in Claude Tag

Claude Tag is Claude working inside a team's Slack. The place where a person messages it decides two things: which external systems Claude can reach (access), and whose name the work carries (attribution). Slack offers three such places.

**In a channel**, Claude acts with the connections that an organization admin set for that channel, and the work is attributed to the agent's own accounts. This follows from a concept called agent identity: in channels, Claude operates under service accounts that an admin provisions for it, and it does not act as the person who asked. Claude Tag connectors authenticate the agent itself rather than any human. Because reach is set per channel, all members of a channel work with the same access. Channels suit shared work that the team should see.

**In a group DM**, attribution again goes to the agent's own accounts. Access comes from the connections an admin set for the workspace and the organization. This suits shared work among a few people who have no channel for it.

**In a one-to-one DM**, the same engine runs on the person's own claude.ai account and uses their own claude.ai connectors. The work is attributed to that person, with one exception: pull requests are authored by the Claude GitHub App from DMs as well. One-to-one DMs suit personal tasks that use one's own data.

Of the three places, the one-to-one DM is the one whose access comes from the asker's account. The same request can therefore reach different systems when it is posted in a channel, where it reaches what the channel was granted, and when it is sent privately.